Crossword collections are mostly grids with short clues, nothing like ordinary prose. A developer at a puzzle syndicate plans to send these books to the Claude API as PDFs for clue checking. He multiplied the page count by a rule-of-thumb number and doesn't trust the result for such unusual pages.

Token counting is the tool for this. It can be used on a specific PDF to estimate what that document will cost.

The general figures for Claude's PDF support are only a guide: typically 1,500–3,000 text tokens per page depending on content density, plus at most 1,568 visual tokens for each page image. A file's real count depends on the total text extracted and on its number of pages. Counting tokens on an actual collection replaces the range with an estimate for that file, which he then prices at standard API rates, with no additional PDF fees.